**Looking up the tunnel proxy's reference values**

Troubleshooting the proxy of a Claude Enterprise MCP tunnel on Docker Compose often begins with what the reference deployment sets.

| Behavior | Setting |
| --- | --- |
| Listens on port 8080 | `listen_addr: ":8080"` |
| Logs at the info level | `log_level: info` |
| Uses a 30-second shutdown timeout | `shutdown_timeout: 30s` |
| Reads its certificate | `tls.cert_file: /data/tls.crt` |
| Reads its key | `tls.key_file: /data/tls.key` |
| Rejects keys that it doesn't recognize in the file | `local_tunnel_client: true` |

All six live in `config/mcp-proxy.yaml`.